Left-out sessions in risk detection on a self-hosted Claude Managed Agents server have two stated causes: the session is too large, or the check reached a limit. Watch the trend as well. When the gap between the total number of sessions and the number reviewed grows, the server might have lost access to the model, which is `claude-haiku-5-5` for these checks.